**Handover memo: two agents on Claude Fable 5.1, and why only one carries a batching reminder**

You are inheriting a summarizer and a computer-use agent. Both call the Claude API with `claude-fable-5-1` through the Python SDK, but their loops differ in one message.

The summarizer receives requests that list the items to fetch. When a request names several things, Claude Fable 5.1 usually issues the tool calls in parallel without being told to, so we added nothing there.

The computer-use agent gets a goal and infers its own next steps. This is the exception: in computer use, custom coding agents and bash-and-editor harnesses, where the next independent calls are implied by the task and nobody requested them explicitly, Claude Fable 5.1 might make one call in each turn. Do not treat that as a quality defect, because the answers are unaffected. It is a cost and speed matter, as every surplus turn spends tokens, a round trip and wall-clock time.

That agent therefore ends each request with this reminder:

```python
BATCH_NUDGE = (
    "First privately list what you need next; then request every item "
    "that doesn't depend on another's result in this one response."
)
```

We deliver it as a turn-scoped system message, a beta feature enabled by `mid-conversation-system-clear-at-2026-08-21`, in which the API clears the entry once a later user message exists. A tool-calling pass appends three messages, and the order matters:

```python
messages.append({"role": "assistant", "content": response.content})
messages.append({"role": "user", "content": tool_results})
messages.append(
    {"role": "system", "content": BATCH_NUDGE, "clear_at": "next_user_message"}
)
```

The first is the model's reply, unmodified. The second holds the tool results and nothing else, and the third is the new copy of the reminder.